The `controls` array is the only place to get an individual control from the Security posture endpoint of Claude Platform's Compliance API. It is never empty, and it arrives whole, because the response has no pagination. The endpoint offers no subresource for one control and none for a summary, so selection happens on the client. In Python, with `posture` as the parsed JSON response:

```python
control = next(
    (c for c in posture["controls"] if c["id"] == "directory_sync_enabled"),
    None,
)
```